**Reasoning carryover from Claude Sonnet 5.6**

Claude Sonnet 5.6's thinking blocks, which hold its reasoning, carry over to just one other model: Claude Opus 5.6. If a conversation moves from Claude Sonnet 5.6 to any other model, the Messages API drops those blocks for the target and doesn't bill for them. The application should go on sending the full history. Should the conversation come back, Claude Sonnet 5.6 reads its own blocks again.